**Our team's rule is that moving to the newer Claude model always saves money once you count finished tasks. Is there a counterexample?**

There is one: the step from Claude Opus 4.8 to Claude Opus 5. On Anthropic's 478-problem SWE-bench Pro subset, with each model at its shipped defaults and priced as a customer is billed, Claude Opus 5 solved 12 more points of tasks than Claude Opus 4.8. It also cost 21% more per solved task. That upgrade bought a higher solve rate at a higher price for each success. The comparison sets two Claude Opus 5 runs against one Claude Opus 4.8 run. Most upgrades in Anthropic's coding tests did cost less per solved task, but this one did not, so test an upgrade on your own tasks before switching.